Which beta header a Claude Managed Agents request needs depends on the endpoint being called, even when a memory store is involved. Calls to memory store endpoints take `agent-memory-2026-07-22`. Giving a session access to a memory store is different: the attachment is made through the sessions API of this beta feature, so the header for that request remains `managed-agents-2026-04-01`.